Twelve combinations of model and effort level sit on a podcast network's spreadsheet, and running its show-notes eval on all of them is too expensive. The network is moving its Claude API app off an older model and wants lower cost at equal quality.

A staircase walk over that grid, with model tiers as rows and effort levels as columns, tests only a few cells. Enter at low effort on the highest new-generation tier that could plausibly win on cost. If a cell passes the quality floor, step down a tier. If it fails, step right to higher effort. Prune cells by the cost of the incumbent, the passing cell currently in the lead.

Two cells sit outside the grid. The frontier tier at low effort is an extension above it, probed on a fail. The old model at low effort is the round-0 diagnostic below it.